**When is it actually worth handing work to a subagent in Claude Code?**

A subagent, a helper that Claude delegates work to, earns its keep in four situations:

1. You have independent pieces of work. Running them at the same time finishes the whole task sooner.
2. The output is long, like a full test run or a wide search. A subagent keeps it out of your main conversation, where it would otherwise be carried along for the rest of the session.
3. You want a review from a reader that hasn't seen how the code was written.
4. The task should have fewer tools than the main session, such as a reviewer that can read files but not edit them.